**Acceptance criteria for a ticket: "Stop using the customer's API key"**

*Context.* The app currently calls the Claude API with a key that the customer supplied. This ticket moves the customer to Linked billing, in which the app sends requests from its own organization and the customer's Claude organization pays. Linked billing is part of Claude Platform OAuth, a Beta Service; it can change and might not be suitable for production use.

*Preconditions*

- The team has confirmed whether Anthropic limited our organization to billing customers. Such an organization can't use Message Batches, Claude Managed Agents or billable code execution, which are the features that can't bill a customer. Without that limit, we can use them and we pay for them.
- The team understands that our data terms govern the requests after the move. If the customer has zero data retention, a business associate agreement (BAA), customer-managed encryption keys (CMEK) or an IP allowlist, none of these extends to requests that run in our organization.

*Done when*

1. The customer is linked, and our database holds their `connection_id`, the ID of the record connecting their organization to their user profile.
2. Their requests authenticate as our operator service account, and no code path reads the customer's key.
3. Those requests set `bill_to: "user_profile"` in `billing_policy`.
4. The stored API key is deleted.
5. The customer has been told about the deletion.

*Verification.* Open the User profiles page in the Claude Console and find the customer's profile. **Requests** should grow with their customer-billed traffic, and that traffic should add nothing to **Your spend**. Allow time before judging the result, since the figures refresh about once an hour and a request can take a few hours to appear.